**Continuing to work during a long process in Claude Code**

You don't have to stop prompting Claude Code while a slow process runs. Claude can answer your next prompts while a long-running command is still executing, because the command runs asynchronously and the session gets back a unique task ID right away. That ID lets the task be tracked and its output retrieved. Whatever the process prints goes to a file, which Claude opens using its Read tool. Claude Code calls these background Bash commands.